**Looking up work items in a Claude API environment**

To see which work items an environment contains, a caller sends `GET /v1/environments/{environment_id}/work`, the operation the Claude API's beta Environments reference calls List Work Items. When detailed information about a single item is wanted instead, appending that item's identifier gives `GET /v1/environments/{environment_id}/work/{work_id}`, which the reference names Get Work Item. Both use the GET method, and the presence of `{work_id}` in the path is what distinguishes them.